On a `compliance_api_accessed` activity, `url` identifies the organization whose Security posture results a Compliance API request read. Requests go to `/v1/compliance/organizations/{organization_id}/security_posture`, one organization per call, and the activity is recorded for those that pass the key, scope, and version checks without a query parameter. The activity also has an `organization_uuid` field, but it is unsuitable for this lookup: any request sent with a key for the parent organization leaves it `null`.